Between verifying a new release and preparing it, an operator upgrading an MCP tunnel in Claude Enterprise should ask whether the images were built in-house to include a forward proxy's certificate authority (CA). If so, build them again on top of the new release and pin the new digests. This step of the upgrade is called "Rebuild any images that you built".